**Immediate versus delayed retries for MCP clients**

An immediate retry is allowed only in one case when an MCP server reports that input is required: the response lists nothing for the client to gather. If the server did list requests, such as an elicitation for a username, the client is obliged to build those inputs first and resend the original request afterward. Under Multi Round-Trip Requests (MRTR) in the 2026-07-28 specification, the deciding factor is whether the `InputRequiredResult` contains an `inputRequests` field.